**Run time of `run_eval`**

`run_eval`, the Python function that processes every test case in the simple evaluation pipeline of the Claude Academy course "Building with the Claude API", takes some time to finish. The course's estimate is that a full dataset can take around 30 seconds even with Claude Haiku, a figure given without a specific Haiku version. Optimization techniques come later in the course.

```python
results = run_eval(dataset)
```